**Our Claude OpenTelemetry spans already have token counts on them. Can finance just invoice internal teams from those?**

Don't bill from spans. They can both overcount and undercount. The Claude API delivers its spans to a Console telemetry destination at least once, so duplicates happen; you can dedupe those on trace ID plus span ID. Missing data is the other problem: a disabled destination or an unsampled trace drops spans. The API disables a destination that redirects, resolves to a private IP, or fails for 24 hours straight.

Use the Usage and Cost API for accounting. Span-based cost views are still workable if you build them from one source per request (SERVER spans or `anthropic.model_request` spans) and reconcile them against that API. SDK and API spans are both in beta.